Loading a skill for a particular user of the Claude for Office add-in can be done inline or by link, and each skill sets just one. Inline delivery puts base64 in `content`; after decoding, the add-in works out whether it has plain `SKILL.md` text or a zipped bundle with assets. Linked delivery uses `url`. Every skill carries a `name` identifier, and a `description` for the skill picker is optional. The admin's bootstrap endpoint returns these entries in the `skills` array.

```json
"skills": [
  {
    "name": "deal-memo",
    "description": "Draft a deal memo from a term sheet",
    "url": "https://yourbucket.s3.amazonaws.com/skills/deal-memo.zip?X-Amz-..."
  }
]
```